A cleanup script at a travel-insurance startup rewrites every retired Claude Sonnet ID in the repository to `claude-sonnet-5-5`. During review, a colleague flags the claims-intake chatbot, which ran on Claude Sonnet 4.5, and asks whether the blanket rule follows Anthropic's recommendations.

It does for the older models only. On September 30, 2026, Anthropic notified developers using Claude Sonnet 4.5 of its retirement on the Claude API and named `claude-sonnet-5-6` as the replacement for `claude-sonnet-4-5-20250929`. The earlier retired Sonnet models (Sonnet 4, 3.7, 3.5 and 3) have `claude-sonnet-5-5` as their recommended replacement.

To match the recommendations, the script needs two rules:

```text
claude-sonnet-4-5-20250929  -> claude-sonnet-5-6
Sonnet 4, 3.7, 3.5, 3 IDs   -> claude-sonnet-5-5
```

The Claude Sonnet 5.6 migration guide covers the chatbot's move. Claude Sonnet 4.5 was retired on Anthropic-operated platforms on November 30, 2026.